A 68% reduction in memory usage, stated for users with many sessions, is the result Anthropic reports for one change to Claude Code, its agentic coding tool. The change removed the session index and put lightweight stat-based loading and progressive enrichment in its place. It applies to the `--resume` flag and shipped in Claude Code 2.1.30.